A technical writer, Hannah, works in Claude Code's Manual mode and approves the same documentation site a dozen times each morning. She wants to say yes once.

The prompts come from WebFetch, the tool Claude uses to look something up on a web page, and a domain can be approved ahead of time in two ways. When a prompt offers **Yes, and don't ask again for `<domain>`**, Hannah can select it. She can also add an allow rule to a settings file herself. This one allows `example.com`:

```json
{
  "permissions": {
    "allow": ["WebFetch(domain:example.com)"]
  }
}
```

To confirm the rule, she runs `/permissions` in a session. The dialog lists the rule, and selecting it shows which settings it comes from, which helps when she can't remember where she put it.